A client developer wrote one catch block for JSON-RPC errors, and her app still shows a spinner after a background video render breaks on the server. The status call itself succeeded, so nothing was thrown. Model Context Protocol (MCP) tasks, as SEP-1686 (created 2025-10-20) designed them, report trouble through two separate mechanisms. Protocol errors are standard JSON-RPC errors for protocol-level issues, such as asking about a task ID that does not exist. Task execution errors are failures in the underlying request, and they are reported through the task's status. Her client needs both checks: handle JSON-RPC error responses, and read the `status` field that `tasks/get` returns. SEP-1686 is preserved as a record of the experimental `2025-11-25` tasks feature and does not reflect later protocol changes.